Going from local changes to an open pull request normally takes a commit, a push and a separate step to create the PR. The Commit Commands plugin folds all three into one step, committing, pushing to a feature branch and creating the pull request, provided the GitHub CLI (`gh`) is authenticated. The slash command that does this is `/commit-push-pr`.